**Q: Our MCP server is protected by OAuth, but I want the agent to act under its own identity, with no particular user's token involved. Can Claude Managed Agents do that?**

Yes, with the `wag` credential type. The name stands for workload authorization grants. It is one of three MCP credential types that a vault (a stored collection of credentials) supports in Claude Managed Agents, which is in beta. The other two are `mcp_oauth` and `static_bearer`.

What sets `wag` apart is that you store no token. The agent calls the OAuth-protected MCP server as itself instead of as a user. As with every MCP credential in a vault, it is keyed by `mcp_server_url`, the URL of the server that it applies to.